Code execution in chats and Cowork can be given every domain (`full_egress`), the admin-added domains plus package managers (`package_managers`), or the admin-added domains (`custom`). Those added domains, labeled "Additional allowed domains" for admins, appear in the string list `code_execution_domain_allowlist`. With network access turned off, that list comes back empty and no template value is reported, only null. In the Compliance API's effective organization settings response, the level of reach is given by `code_execution_domain_allowlist_template`, which admins see as "Domain allowlist".